**Q: I saw something called Fathom in the Claude marketplace. What is it, roughly?**

Fathom is a plugin listed in the Claude marketplace on claude.com, where it appears under the title "Fathom – Your Meeting Intelligence Layer". Its subject is meetings. The listing's tagline reads: "Your meeting notes, transcripts, and context – now part of every Claude conversation". By the listing's own description, then, the plugin's purpose is to bring the record of a user's calls, meaning the notes, the transcripts and the surrounding context, into the conversations that person has with Claude. The listing page includes an "Add to Claude" button.